`client.organization.workspaces.list` in the Anthropic Python SDK returns an organization's Claude Platform workspaces through the Admin API. You iterate over the result, and the SDK requests further pages on its own as needed. For that reason, `limit` controls the size of each page and doesn't cap the total. This example reads an Admin API key from `ANTHROPIC_API_KEY`:

```python
client = anthropic.Anthropic()

workspaces = client.organization.workspaces.list(limit=10, include_archived=False)

for workspace in workspaces:
    print(f"{workspace.id}: {workspace.name}")
```